A QA tester at a real estate company has been told that the video component for virtual property tours was just upgraded. He needs to know which stages of a call to exercise, and in what sequence.

The upgrade checklist for the Flutter Zoom Video SDK, found on the Version Drift page of the partner-built Zoom plugin for Claude in anthropics/knowledge-work-plugins, spells this out in its third step. It says to re-test the lifecycle in this order:

```
init -> join -> media -> leave -> cleanup
```

The tester therefore starts with initialization, joins, exercises media, leaves, and finishes with cleanup. The last two stages are part of the re-test, so he doesn't stop once media works. According to the plugin's page, the Flutter wrapper, the native SDKs and the docs can drift independently, which is why the checklist revisits the lifecycle at upgrade time.